The review-reputation skill in Anthropic's Small Business plugin lists four Shopify order patterns as worth surfacing. The first is fulfillment time drifting up across a period, where the window is compared to the prior one and both numbers are reported. The second is repeat refunds against one product or one date range. The third is a rise in partial or split shipments. The fourth is first-order customers who never came back, expressed as a share of the window.